# Code review: a Rust MCP tool that drops its structured content

**Context.** The change ends a tool method in a Model Context Protocol (MCP) weather server written in Rust with `rmcp` 3.4. The variable `text` holds the formatted alerts and `alerts` is a `Vec<Alert>`, the type declared as the tool's output schema.

```rust
Ok(CallToolResult::success(vec![ContentBlock::text(text)]))
```

**Comment 1: only one channel is filled.** A `CallToolResult` has room for two things. Human-readable text goes in `content`, and JSON matching the tool's output schema goes in `structured_content`. In this server every tool is meant to return structured content beside its text, which is why types such as `Alert` and `Forecast` were defined to describe it. The line above sets the text and never attaches `alerts`.

**Comment 2: use a shared helper.** The function below accepts the text and any value that implements `Serialize`. It serializes the value first, creates the success result from the text, and then assigns the JSON.

```rust
fn dual_channel_result(
    text: String,
    structured: impl Serialize,
) -> Result<CallToolResult, ErrorData> {
    let value = serde_json::to_value(structured).map_err(|e| {
        ErrorData::internal_error(format!("failed to serialize structured content: {e}"), None)
    })?;
    let mut result = CallToolResult::success(vec![ContentBlock::text(text)]);
    result.structured_content = Some(value);
    Ok(result)
}
```

**Comment 3: keep the error mapping.** `serde_json::to_value` can fail. The `map_err` call converts that failure into `ErrorData::internal_error`, with the underlying error in the message and `None` as the second argument, and `?` returns it as an `Err`.

**Requested change.** Replace the tool's last line with this call, whose return type already matches the method's:

```rust
dual_channel_result(text, &alerts)
```